**New sessions return a 400 while old ones run fine. What should I check?**

*My main agent's tools look clean, and yesterday's sessions are still going.*

Look for a custom tool named `ant__...` beyond the main agent. Claude Managed Agents (beta) refuses a new session with a 400 when such a tool is present on any of these:

- the session's agent, judged after any overrides are applied
- an agent in its roster, the agents it can delegate to
- an agent in `workflows.predefined_agents`, the list used by dynamic workflow runs

Existing sessions go on, which matches what you're seeing. Check your overrides and each worker agent. Fix an affected agent with an update that sends `tools` with no `ant__` name, renaming or removing the tool.